While trimming his project's JSON file, Idris deleted a line about usage terms that looked redundant. His add-on for Claude, which drafts site reports for building contractors, is now blocked when he validates it for a public listing.

The block comes from a license rule in Anthropic's plugin directory. The directory requires either a `LICENSE` file in the plugin folder or a `license` field in `plugin.json`, and validation blocks a Claude plugin that has neither. One of the two is enough. Idris can restore the field in `.claude-plugin/plugin.json`, shown here without the manifest's other fields:

```json
{
  "license": "MIT"
}
```

If he prefers to leave that field out, he adds a `LICENSE` file to the plugin folder instead. The license check runs through the **Validate** button in the developer portal, not in Claude Code's `claude plugin validate` command.